The state of Anthropic Human Review, where Anthropic's team reviews what automated safety monitoring finds, follows from how a Claude Platform workspace is set up. New workspaces on Anthropic-managed storage have it on by default. Workspaces using Enterprise Frontier Safeguards (EFS), which lets an organization bring its own storage and do its own review, always have it off. In an EFS workspace, a Safety Case goes to the organization's own team for review in place of Anthropic's team.